`bundle_attachment_not_supported` is a status `400` error in the Claude Tag API (beta, Claude Enterprise organizations only). It means the Bundle has an attachment that the API doesn't support editing, such as the organization, an environment, a member's account, a project, a member's one-to-one chat with Claude, or an Enterprise Grid as a whole. The API refuses even a request that would change nothing. Deleting the Bundle's credentials with the API still works, and other changes are made in claude.ai.